Reviewing a teammate's Claude Platform code, an engineer might notice results that carry a `toolset_name`, along with configs, member tools and batch actions. Those pieces point to Computer Use configured through `computer_toolset_20260801`. If another service in the same codebase still names `computer_20251124`, that service is a candidate for migration, and migration steps exist for exactly that move from the older identifier to the toolset.